**Dashboard specification: prompt cache health for a Claude Messages API service**

**Inputs.** Each charted turn sent the `diagnostics` object (cache diagnostics) with a real `previous_message_id`. From the response we log `diagnostics`, which describes any change from the previous request, and `usage.cache_read_input_tokens`, the number of input tokens read from the prompt cache.

**Panel A: turns with high cache reads.** Plot two series.
- *Clean hit:* `diagnostics` is `null`. The cache worked and no action follows.
- *Hit with a late change:* `cache_miss_reason.type` is one of the `*_changed` values. Something was altered near the end of the prompt, but an earlier `cache_control` breakpoint still matched. Expect this series to be small. It should open a low-priority ticket, because the fix is worthwhile and the impact is low.

**Panel B: matching requests that read little or nothing.** Count turns where `diagnostics` is `null` and reads are low or zero. Do not title this panel "prompt changed". The requests were the same, and the cache held nothing for them, either because the entry had expired or because the prompt is under the minimum cacheable length.

**Panel C: no verdict.** These turns stay out of panels A and B whatever their token counts are.
- *Pending:* `cache_miss_reason` is `null` inside a non-null `diagnostics` object. The comparison was still in progress, so the row links to the next turn in the conversation.
- *Not compared:* `type` is `previous_message_not_found` or `unavailable`. Neither comes from a completed comparison, so neither can be read against cache read tokens.

**Implementation warning.** `diagnostics: null` and `{"cache_miss_reason": null}` are different values, and the log schema must keep them apart.